If one Claude response calls the same weather tool for Dallas and for San Francisco, each answer has to point at its own call. The Anthropic Java SDK's beta types make that connection by ID: the value of `toolUseBlock.id()` is copied onto the result through `.toolUseId(...)` on `BetaToolResultBlockParam.builder()`. The finished block then becomes a content block for the next user message by passing through `BetaContentBlockParam.ofToolResult(...)`. Below, `weather` stands for the tool's output.

```java
BetaToolResultBlockParam block = BetaToolResultBlockParam.builder()
    .toolUseId(toolUseBlock.id())
    .contentAsJson(weather)
    .build();

BetaContentBlockParam param = BetaContentBlockParam.ofToolResult(block);
```